**The notification after ending EFS for a customer**

After a platform ends Enterprise Frontier Safeguards (EFS) for one of its customers, Anthropic sends a webhook event indicating that the customer's EFS status might be different now. The same event type is used when a feature in `programs.efs.features` goes `inactive`, and when Anthropic grants or withdraws approval, among other cases. A platform on Claude Platform subscribes a webhook endpoint to receive it. The event type is `user_profile.program_status_updated`.